**Q: Revyl plus Claude: where do I paste the API key?**

There is no key to paste. Connecting the Revyl plugin to Claude takes two steps: you sign in with your Revyl account, and then you choose which organization to connect. No API key is needed, and you don't have to install anything locally either. After that, Claude can work with the chosen organization, listing its apps and their latest builds, opening the Revyl Atlas map of an app's screens and flows, and starting iOS or Android cloud devices when you ask for one.